From a first website visitor signal to a saved account, the work is split across six skills. `a-getting-started` (Getting Started) checks readiness, `daily-visitor-brief` (Daily Visitor Brief) surfaces high-intent accounts, `visitor-company-brief` (Visitor Company Brief) researches a company that visited, `find-my-buyer` (Find My Buyer) finds contacts there, `outreach-companion` (Outreach Companion) helps personalise outreach, and `add-to-pipeline` (Add to Pipeline) adds companies to lists. All six ship in the Leadfeeder plugin on the Claude marketplace.